**`TurnHooks.activity` and the activity feed**

`TurnHooks.activity` is the callback through which the bridge in the Chat SDK × Claude Managed Agents quickstart (anthropics/claude-quickstarts) reports progress. The Chat SDK web adapter v1 carries message text only, with no tool or data parts, so progress needs a second lane. Reported events include `agent.tool_use` with a short input hint, `agent.tool_result`, `agent.thinking`, `span.model_request_start` and retries. `src/app.ts` fans them out per thread on:

```
GET /api/activity?conversation=...
```

The page tails this with an `EventSource` during a turn. The feed stores nothing, so a tab attaching mid-turn sees only the rest of the turn.